Lena founded an online stationery shop and has noticed orders arriving from Los Angeles and San Diego. She asks her lawyer whether having any California customer automatically brings her business under that state's privacy law.

According to the `compliance-check` skill in Anthropic's Legal Productivity Plugin (anthropics/knowledge-work-plugins on GitHub), the scope has two parts. The CCPA/CPRA (California Consumer Privacy Act / California Privacy Rights Act) applies to businesses that collect personal information of California residents and meet revenue, data volume or data sale thresholds. Collecting Californians' information is one condition, and meeting a threshold is the other.

Lena's lawyer therefore has to compare the shop's revenue, data volume and data sales with the thresholds. Since the skill does not provide legal advice and warns that regulatory requirements change frequently, the current thresholds should be checked with authoritative sources.